Grace is building a small helper that runs only on her laptop, used by her alone from a desktop application, and she would like to skip network setup entirely. For this, the best practices reference in the mcp-builder skill of Anthropic's anthropics/skills repository recommends the stdio transport, in which an MCP server communicates over standard input and output streams. It suits local integrations, command-line tools, local development environments, desktop application integration and single-user, single-session scenarios. Setup is simple, no network configuration is needed, and the server runs as a subprocess of the client. One warning affects the debug messages Grace planned to print: a stdio server should not log to stdout, and should send its logging to stderr instead.